# Review of a managed settings change for Claude Desktop previews

An administrator wants HTML previews in the Code tab's SSH and WSL sessions to stop running scripts. The target Windows computers run Claude Desktop and receive no Claude Code managed settings today. The proposed new managed settings file:

```json
{
  "disableRemotePreviewScripts": true,
  "disableBrowserExternalNavigation": true
}
```

**Comment 1: `parentSettingsBehavior` is missing.** Desktop hands its own policy to Claude Code. As soon as these computers have managed settings, Claude Code will ignore that policy unless the value is `"merge"`.

**Comment 2: the second key may be unnecessary.** It's the workaround for Browser pane previews on versions older than v5.1231.0, and updating Desktop is the alternative. Any computer receiving `disableBrowserExternalNavigation` loses external browsing, and its effect on Cowork and chat needs checking first. It doesn't help with an outdated file pane either, since both keys need v7.37095.0 or later there.

**Comment 3: WSL will break.** On Windows, creating a managed settings file removes WSL sessions until the administrator allows them.

The revised file, for computers on v7.37095.0 or later:

```json
{
  "disableRemotePreviewScripts": true,
  "parentSettingsBehavior": "merge"
}
```

**Comment 4: don't reuse this file everywhere.** A computer that already gets Claude Code managed settings should have `disableRemotePreviewScripts` added to those existing settings, with `parentSettingsBehavior` left at whatever it is there. If such a computer has more than one MDM policy or managed settings file, the key belongs in the highest-ranked one.